**Q: `diligence-grid` in claude-for-legal uses three leaf workers like the other templates, I assume?**

It uses four, which makes it the exception among the five managed-agent templates in anthropics/claude-for-legal. Its leaf workers (the subagents that its orchestrator calls) are doc-reader, extractor, normalizer and grid-writer, and grid-writer alone has `Write`. The template matches the corporate-legal plugin and watches a virtual data room (Box, Datasite, Intralinks, iManage) for new uploads and batch review. Its steering event, the instruction sent to the session, names a folder and a schema:

```
Review folder <path> against schema <schema-id>
```